**Typed tool input from plain JSON Schema**

A tool's input can be written directly as a JSON Schema object, with `type`, `properties` and `required`, and still arrive typed in the tool's `run` function. In the Anthropic TypeScript SDK, the type of `input` is inferred from the supplied schema. The beta helper that provides this inference is `betaTool`, found at `@anthropic-ai/sdk/helpers/beta/json-schema`.

```ts
import { betaTool } from '@anthropic-ai/sdk/helpers/beta/json-schema';

const multiplyTool = betaTool({
  name: 'multiply',
  description: 'Multiply two numbers',
  inputSchema: {
    type: 'object',
    properties: { a: { type: 'number' }, b: { type: 'number' } },
    required: ['a', 'b'],
  },
  run: (input) => {
    const { a, b } = input;
    return String(a * b);
  },
});
```